Mei is designing a desktop assistant that connects to Model Context Protocol (MCP) servers, some of which publish packaged workflow instructions. Her team is split. One group wants the model to pick a workflow on its own, and the other wants a menu where the user chooses. They wonder which approach the protocol requires.

The MCP Skills extension (`io.modelcontextprotocol/skills`) requires neither, since it does not mandate a specific user interaction model. The host application, here Mei's assistant, determines how skills (directories containing a `SKILL.md` file and optional supporting files) are exposed to the model and to the user.

Both designs are therefore allowed. The model can select a skill based on its name and description, which the host finds in the `frontmatter` of each `skills/list` entry, or the user can select a skill explicitly. Mei's team can make the choice on product grounds.